**Claude Whiteboards: focusing on an area and moving the board onward**

Claude Whiteboards, Anthropic's shared brainstorming board (in beta), lets a user focus on any part of a board by dragging a box around it and asking Claude questions. After the brainstorming is finished, the board has several possible destinations. Claude can turn it into a doc or a deck, or bring it into tools like Lucid, Miro, or Vani by Zoho, where the team can continue working on it.